**Skipping approval prompts in Claude Code, and the warning attached**

Dangerous and destructive outcomes can follow when Claude Code runs with its permission checks skipped, Anthropic cautions, so the practice should be kept to isolated environments. Some developers still bypass the checks, which by default ask for approval on each file write and bash command. The option they use to do it is the flag `--dangerously-skip-permissions`.